**My deploy script calls the plugin create method exactly once, so a failure means exactly one request went out, right?**

That assumption is unsafe. The SDK can send a failed upload again by itself, so one call in your code can produce more than one request. Account for this before automating uploads to the Plugins API (Claude Enterprise organizations only). In the Python SDK, an archive upload looks like this:

```python
client = anthropic.Anthropic()

with open("dist/sales-toolkit.zip", "rb") as archive:
    plugin = client.organization.plugins.create(
        files=[archive],
        release_notes="First release",
    )

print(f"id: {plugin.id}")
print(f"served_version_id: {plugin.served_version_id}")
```

The archive is opened in binary mode and passed as the only item in `files`. The returned plugin exposes `id` and `served_version_id`. The key needs the `write:plugins` scope.